A tool call in Marcus's invoice-processing agent was blocked, and another ran without ever reaching his approval function. He has a hook, some rules, and a mode configured, and he can't tell which one made each decision.

The Claude Agent SDK has a fixed order he can trace. When Claude requests a tool, Claude Code checks the call at six steps:

1. Hooks
2. Deny rules
3. Ask rules
4. Permission mode
5. Allow rules
6. The `canUseTool` callback, the function his app supplies to approve or reject calls

Each step can decide the call, send it to `canUseTool`, or pass it on to the next step. Marcus walks each call down the list. A matching deny rule at step 2 would explain a block. Approval by the permission mode or an allow rule would explain why his callback never ran.